**Resuming a Claude Code session that already has edits**

On resuming or continuing a session where the main loop had already made a successful edit, the changes pane need not wait for a fresh one: once the terminal's width is known, it opens under the usual conditions for opening by itself. An exception arises when the working tree lists nothing. The built-in panel would open on the restored history anyway, but the plugin version holds off until another edit or shell command lands. That plugin is Claude Code's `diff` mod, which provides `/diff`.